# Troubleshooting: surprises after moving to TypeScript Claude Agent SDK 0.3.302

**Symptom: a session that used to run in auto mode now waits for approvals.**
Check whether your code omits `permissionMode`. Version 0.3.286 had made such sessions start in auto mode on third-party providers or with telemetry off. Version 0.3.302 changed this, and an omitted value starts in `default` mode on third-party providers, with telemetry off, or on a fresh install. State the mode to keep the earlier behavior:

```ts
permissionMode: 'auto'
```

**Symptom: subagents with `subagent_type: "fork"` show up, though you never enabled them.**
Fork subagents became on by default in SDK sessions in 0.3.302, matching the terminal. `run_in_background` was still offered after the change. To switch forks off, set this environment variable:

```sh
CLAUDE_CODE_FORK_SUBAGENT=0
```

**Symptom: Claude thinks even though thinking is disabled.**
Version 0.3.300 changed `thinking: { type: 'disabled' }` and `maxThinkingTokens: 0` to run as adaptive thinking on models that can't turn thinking off. On such a model, neither setting stops thinking.

**Symptom: a login refresh fails, but your authentication-error handling never runs.**
Look at free disk space. When a full disk keeps the login from being refreshed, 0.3.301 changed the two reported values:

| Field | Before 0.3.301 | In 0.3.301 |
|---|---|---|
| `error` | `authentication_failed` | `invalid_request` |
| `api_error_status` | 401 | `null` |

Code that matches only `authentication_failed` or a 401 status will miss this case.